Ray sells air-conditioning parts and says his busy stretch winds down at the end of August, 47 days after his next order lands. A standard order would cover more days than remain.

When an owner names an end date, the inventory-planner skill in Anthropic's Small Business plugin tells Claude to cap the order at the days left in the season:

```
days_left       = season_end_date − expected_arrival_date
target_uncapped = (60 + lead_time_days) × sizing_velocity
target_capped   = days_left × sizing_velocity
```

Here `sizing_velocity` is the daily sales rate used to size the order. The cap is never silent: Claude shows both numbers and says which is being ordered.

In the skill's example, Ray sells 7.0/day with 20 on hand, so the capped need is 309 units, or 8 cases at USD 1,184. Uncapped, it would have been 11 cases at USD 1,628.